**Q: A coworker mentioned an Anthropic write-up about a security startup that built an investigator agent on Claude. What was it, and when did it come out?**

That is "How Outtake built a cyber investigator on Claude," written by Michael Segner and published by Anthropic on July 22, 2026. It belongs to the series "How startups build with Claude," which highlights how startups are transforming their industries with AI. The article describes how Outtake, an AI cybersecurity platform, built the Recon Agent, a long-running autonomous cyber investigator. Outtake built the agent on Claude with two tools, Claude Code and the Claude Agent SDK. The article's stated focus is how Outtake ensures that multi-hour agent sessions stay on track to uncover attack network operations.